**`POST /v1/organizations/claude_tag/bundles/$BUNDLE_ID`**

This request in the Claude Tag API (beta, Claude Enterprise plan) updates an existing bundle, where `BUNDLE_ID` is the `id` returned when the bundle was created. Sending `display_name` renames it. The `description` and `instructions` fields change through the same request, and any field left out of the body keeps its value.

```bash
curl -X POST \
  "https://api.anthropic.com/v1/organizations/claude_tag/bundles/$BUNDLE_ID" \
  -H "content-type: application/json" \
  -H "x-api-key: $ANTHROPIC_API_KEY" \
  -H "anthropic-version: 2026-10-21" \
  -H "anthropic-beta: experimental-claude-tag-2026-10-21" \
  -d '{"display_name": "Support and billing tools"}'
```